A skill, in Claude Academy's AI Fluency for Scientists (beta), saves work you did with Claude in a chat so you can trigger it again at any time. To create one for a weekly report, ask in the same chat where the work happened: "I would love to get a report like this every week. Set up a skill so that when I say 'give me my weekly news report,' you do all of this again, with my feedback built in." If Claude can't save skills for you, ask it for a step-by-step guide.